**Q: Will I get any heads-up about what's happening while my tiered lesson is being built in Claude for Teachers?**

The `k12-lesson-differentiation` skill calls for two kinds of updates. Once the teacher's path is set, meaning the draft offer has been answered, it tells Claude to say in one or two sentences what it is about to do. The skill's own example is: "I'll read your lesson, ground it in the standard and curriculum materials, design the three tiers, and build the worksheets."

When a task-list or to-do tool is available, Claude is also told to outline the skill's steps there so the teacher can watch them check off. The only accepted reason to skip the outline is that no such tool exists in the conversation.